Serving many tenants in production, operating in a regulated environment, or needing full control over networking, isolation and cost all point to the same hosting choice for a Claude Agent SDK agent written in Python. Moving there involves no rewrite, since the container image and HTTP interface carry over unchanged from Docker and Modal and the additions sit around the agent. In the Claude Cookbook recipe "Hosting your agent", this choice is tier 3, Kubernetes.